Priya runs marketing alone at a small logistics software company. Last Thursday's webinar went well, and the recording now sits untouched because rewriting it three different ways would eat her week. She wants one long piece for the website, something for LinkedIn, and a few quick posts, all sounding like her company.

Claude Cowork fits this job. Claude Academy has a use case for it called "Repurpose content across channels," listed as a 10-minute Marketing task. It shows how Claude Cowork turns one webinar into a blog post, a LinkedIn thread, and short social posts, each in the brand's voice. Priya puts the transcript and slides into one folder, gives Claude access to that folder in the Claude desktop app, and asks for the three formats by name. Claude writes the drafts back to the same folder.